**Do Fable and Mythos match version for version?**

*We use `claude-fable-5-2` for schema-based extraction and want to try a Mythos model alongside it. I've heard only the preview Mythos does structured outputs. Is that so?*

No. Structured outputs, the feature that makes Claude's response follow a JSON schema sent with the request, are supported on the same three numbered versions in both families:

- Version 5: `claude-fable-5` and `claude-mythos-5`
- Version 5-1: `claude-fable-5-1` and `claude-mythos-5-1`
- Version 5-2: `claude-fable-5-2` and `claude-mythos-5-2`

`claude-mythos-preview` supports structured outputs as well, which brings the count to four Mythos IDs and three Fable IDs. The Mythos model with the same version number as yours is `claude-mythos-5-2`.